**Welcome note to a new engineer on a Claude Fable 5.2 project**

Welcome aboard. Our product runs on Claude Fable 5.2, which we call through the Claude API with the model ID `claude-fable-5-2`. Four resources will get you oriented in your first week.

Start with the guide titled "Prompting Claude Fable 5.2." Anthropic uses it to describe the behavioral differences of this model and the prompting patterns specific to it. Read it before you rewrite any of our prompts, even if you have worked with other Claude models.

Next, open the Claude Fable 5.2 migration guide. It explains what changes from two starting points, Claude Fable 5.1 and the Claude Opus models. Our research service began on Claude Fable 5.1 and our reporting service began on a Claude Opus model, so both paths apply to code that you will touch.

When your code needs to know what the model supports, ask the Models API. It lets a program query limits and capabilities directly. Claude Fable 5.2 has a 1M-token context window and a 128K-token maximum output, and our tooling can look up limits of that kind instead of relying on someone's memory of them.

Finally, you may wonder what instructions Claude Fable 5.2 runs under in Anthropic's own products. The system prompt that it uses on claude.ai and in the Claude apps is public. You can find it with the other system prompts in the Claude Platform release notes.